# The advisor during a model change in Claude Managed Agents

In Claude Managed Agents, a beta feature, an agent can have an advisor: a second model that it consults. Because two models are involved, changing the agent's own model is constrained by the advisor. The pair that results from an update must be valid; otherwise the API rejects the request with a 400 error. When the existing advisor cannot pair with the new model, both models are changed in a single update.

The advisor setting lives in the agent's `multiagent` block, and that block comes in more than one type. Retrieve the agent and read the type before you compose the request, since the two types treat omitted settings differently.

| Block type | What to send | Settings you omit |
| --- | --- | --- |
| `multiagent_20261001` | Just `type` and `advisor` | The agent keeps them |
| `coordinator` | The entire block as retrieved, with the advisor's new model | Each one takes its default |

A second consideration is what the application can see. Certain advisor models deliver their full advice to the agent while the client receives only a placeholder, and a new agent model might pair exclusively with an advisor of that kind. Code that reads the advice can therefore lose its input after a valid update. Before changing either model, the owner of such code should check how consultations work.

Retirement applies to advisors as it does to main models. If an agent version uses a retired model in either role, creating a session with that version returns a 400 error. The remedy is to update the agent, resend the model settings worth keeping, and point any version pin used at session creation to the new version.